**Q: So my helical miniprotein designs from Binder Gauntlet all outscore avelumab and PD-1 in the PD-L1 back-test table. I'm pretty excited! What should I make of that?**

That outcome is expected, and the back-tests page says not to read it as tighter binding. It tells users to expect designed helical miniproteins to score *above* every real binder in that table. The programs, ESMFold2 (fast and full) and Protenix, are most confident about idealised de novo proteins folded from one sequence, and least sure of natural domains and antibody loops. The binder is folded without an alignment, which favours de novo proteins over natural domains and antibodies. A panel selected with these same programs also scores well on them by construction.